A junior engineer inherits a hotel concierge bot that runs on Claude with Amazon Bedrock and looks up live room availability. To trace a guest's question through the code, he needs to know which piece comes into play when.

The bot relies on tool use, which gives Claude access to external data. The Claude Academy course on Claude with Amazon Bedrock marks the code components in the order in which they execute:

1. JSON schema: goes with the initial request to Claude.
2. ToolUse part: Claude's request for the specific data it needs.
3. Tool function: the code that the server runs to fetch the data.
4. ToolResult part: the fetched data going back to Claude.

Claude then gives its final answer. Developers often write these pieces in a different order, starting with the tool function.